**Q: If my guard script crashes on the remote host, I want Claude Code to stop the action rather than carry on. Is there a switch for that in Claude Desktop SSH sessions?**

Yes. Add `"onFailure": "block"` beside `"command"` in the hook definition in the remote machine's managed settings:

```json
{
  "type": "command",
  "command": "/opt/claude-hooks/scripts/guard.sh",
  "onFailure": "block"
}
```

With this setting, Claude Code blocks the action when the command hook itself fails. Test the setting after you add it. It doesn't make the hook tamper-proof: the hook still runs under each user's own login, so a user can get around it.